Two things went wrong at once for a cinema chain: a certificate's private key leaked, and the administrator's Claude login may have been taken in the same incident. The affected Claude Enterprise MCP tunnel, which routes to the showtime server, is already archived, and the team wants to hurry on to the next step.

When an Owner's account could also be compromised, the response adds a check after archiving. The account is secured first. Then each tunnel is checked, not only the archived one, and the response continues after that check.

This order differs from the case where an Owner's account is the only thing that could be compromised. There, the check comes before any archiving, and only a tunnel with an unknown certificate or token is archived.